**A quick flick of the wheel in Claude Code sends me much farther than slow clicks do. Can every notch move the same amount?**

What you're seeing is wheel acceleration. In fullscreen rendering, a research preview, Claude Code raises the scroll rate when you spin the wheel quickly, so a fast spin travels farther than an equal number of slow notches. It is independent of the base speed set by `CLAUDE_CODE_SCROLL_SPEED` or `/scroll-speed`.

For a constant rate per notch, set `wheelScrollAccelerationEnabled` to `false` in `settings.json`:

```json
{
  "wheelScrollAccelerationEnabled": false
}
```

The setting needs Claude Code v2.1.174 or newer.